**The `@internal` tag in the Anthropic SDK for TypeScript**

`@internal` in a doc comment makes the build of the Anthropic SDK for TypeScript drop that statement from the published types. This applies to any statement, including an `import` that sits under a file-header comment containing the tag. The repository's CLAUDE.md therefore says to tag only a declaration that no published type refers to. `./scripts/lint` type-checks the built declarations, and the generated tests against them, so a tag that breaks either one fails there.